**History** and **Share** are Playground features in the Claude Console, and both are turned off in any workspace that uses a customer-managed encryption key (CMEK). In such a workspace, the Playground also stops saving new prompts and responses in the browser. The condition is per workspace: it applies where the customer's key is in use.